**Q: I assumed Multi Round-Trip Requests is an optional extra that sits next to the old way MCP servers send elicitation requests. So nothing breaks, right?**

That assumption is wrong. In the Model Context Protocol proposal SEP-2322 (created 2026-02-03), the Multi Round-Trip Requests mechanism replaces the earlier approach of sending server-initiated requests, meaning requests such as elicitation or sampling that a server sends while handling a client's request. The proposal explicitly calls this a breaking change. It is a replacement for the earlier flow, in which the server opened an SSE stream to send its request. Because SEP-2322 is a Final, historical record of the accepted design, consult the current MCP specification and its changelog for the requirements that apply now.